**Handling many Claude Code events with one hook**

One handler function in a Claude Code mod can cover a group of events without naming them one by one. To receive all the settings hook events, pass `'classic.*'` as the event name in `on`. To receive most events, pass `'*'`. Telemetry events fall outside `'*'`, so a mod that wants them has to register each by its own name and add the filter `{ to: 'collector' }`. An event name written with `*` in this way is called a wildcard.

```javascript
on('classic.*', async ($, e, next) => {
  return next(e)
})
```